# How to Install, Sign In and Check Claude Code from the Terminal

**Step 1: choose a version.** `claude install [version]` installs or reinstalls the native Claude Code binary. The argument can be an exact version such as `2.1.118`, or the word `stable` or `latest`. To move an existing installation to the latest version, run `claude update`.

```bash
claude install stable
```

**Step 2: sign in.** `claude auth login` signs you in to your Anthropic account. Three flags adjust it:

- `--email` pre-fills your email address.
- `--sso` forces SSO authentication.
- `--console` signs in with Anthropic Console, for API usage billing instead of a Claude subscription.

```bash
claude auth login --console
```

To log out of the account later, run `claude auth logout`.

**Step 3: confirm the login.** `claude auth status` reports the authentication status as JSON by default, and `--text` gives output meant for a person to read. The exit code is 0 when you are logged in and 1 when you are not.

```bash
claude auth status --text
```

**Step 4: check the installation.** `claude doctor` prints diagnostics without starting a session. The report includes install health, validation errors in settings files, and Remote Control eligibility. It is read-only, so it changes nothing. The setup checkup that can also apply fixes is `/doctor`, which runs inside a session.

**Step 5: start working.** Run `claude` for an interactive session, or supply the first prompt on the command line:

```bash
claude "explain this project"
```